**What did this Slack thread settle?**

A long Slack thread often mixes points that were settled with points nobody has closed. To separate the two, send `@Claude what got decided in this thread, and what's still open?` That message is one of the one-off catch-up prompts for Claude Tag. Its scope is a single thread, and the answer is a summary, returned once, of the decisions made and the items that remain open.